**Q: I'm reconciling Claude API spend and treating every flagged thinking block as free. Is that accurate?**

Only for one of the two entry types. The `input_transformations` array, returned under the beta header `thinking-binding-controls-2026-08-01`, reports replayed `thinking` blocks affected by preserved-thinking checks, and its types differ in both delivery and cost:

| `type` | Reached the model? | Billed? |
|---|---|---|
| `thinking_dropped` | No, it was removed | No, whatever the `reason` |
| `thinking_mismatch_allowed` | Yes, unchanged | Yes |

A `thinking_mismatch_allowed` block failed the prefix check, meaning the conversation before it had changed, but the request got no error, which is possible on Claude Fable 5.1 with `prefix_mismatch_behavior` unset. Count those blocks as paid input and exclude only the `thinking_dropped` ones.